Claude Code's login wizard and its manual setup are the two ways to configure Google Cloud's Agent Platform (formerly Vertex AI). The wizard serves a person signing in with their own Google Cloud credentials and walks them through the Claude Code configuration. Manual setup relies on environment variables instead, which suits CI or a scripted enterprise rollout. For a deployment across a team, use the manual steps and pin the model versions before rolling Claude Code out.